The key-value table built by `createHeaderBanner` in the S&P Global tear-sheet skill has one row, spans 100% width and holds two cells of 50% width each. Both cells have `BorderStyle.NONE` borders and a white fill. The function's `leftFields` and `rightFields` arguments are arrays of `{ label, value }` objects; each object becomes one paragraph with a bold label run followed by a regular value run, both at size 18.

```javascript
new Paragraph({
  children: [
    new TextRun({ text: f.label + "  ", bold: true, size: 18, font: FONT }),
    new TextRun({ text: f.value, size: 18, font: FONT }),
  ],
  spacing: { after: 40 },
})
```